**Q: For long Claude conversations I plan to use the 1-hour prompt cache plus compaction. Are both production-ready on every provider?**

Their status differs. Prompt caching is GA at both durations, 5 minutes and 1 hour, on the Claude API, Claude Platform on AWS, Amazon Bedrock, Google Cloud Vertex AI and Microsoft Foundry. Compaction reaches the same five platforms but is in beta on each, and context editing is in the same position.

There is a model-specific gap on Bedrock as well. Claude Fable 5.2 and Claude Mythos 5.2 are not listed there for on-demand, background or keep-tail compaction. If you run either model on Bedrock, don't design around those three compaction modes being available.